A business with nothing but a data export, such as a CSV or JSON file, can still get a scaffolded commerce agent. Its backend copies the structure of `MockRetail` and `MockRetailMerchant` from `anthropics/commerce-agents`, substituting the export for `storefront_fixtures.py` or `merchant_fixtures.py` as the data being loaded. Flows the export cannot support stay out of the index. The commerce-builder command `/scaffold-commerce-agent` has this arrangement recorded as "fixture-backed".